Every Monday, Dana in sales operations copies lines from an agent's terminal printout into Salesforce by hand. The printout reads well: "HEALTH: At-risk (despite strong usage)", then a list of signals. But no program can take it in as it stands.

The agent is built on the Claude Agent SDK, and the fitting feature is structured outputs. Prose suits humans reading a terminal and is hard to pipe into a downstream system. With structured outputs, the model returns JSON validated against a schema that the developer defines, for example:

```json
{
  "account_id": "A-2201",
  "health": "at-risk",
  "confidence": "high",
  "positive_signals": ["Usage up 40% QoQ", "88% seat utilization"],
  "risk_signals": ["Executive sponsor departure (Feb 4)"],
  "recommended_play": "Identify new champion before renewal. Move conversation earlier."
}
```

Dana's developer can parse this in Python with `json.loads()` and feed it straight into Salesforce, a dashboard or an alert system.